**Q: I've built plenty of integrations. Before committing to a custom API wrapper for a plant's ERP, what does the Claude for Manufacturing plugin want verified?**

Its access ladder lists three checks for Tier 3, a scoped custom MCP wrapper over a documented API. First, whether the customer's license tier includes API access. Some ERP vendors charge separately for it; the ladder says finding this out late costs a week and calls it the single most common surprise at this tier. Second, rate limits, measured against the data volume the skills actually need. Third, the auth model and token lifetime: a token expiring every 90 days needs a renewal path the customer knows about.